Mei manages developer tooling for a game studio and is comparing ways to connect the studio's coding agents to its internal knowledge. Her checklist has three questions. Can an agent look things up? Can a wrong or missing entry be fixed? Is there a record of a working session?

The Claude marketplace listing for AWS Context, a plugin made by Amazon Web Services, names one capability for each. The listing calls the store involved "your agent context graph". First, the plugin retrieves from that graph. Second, it can correct the graph or extend it. Third, it records sessions. In the listing's own words: "retrieve from your agent context graph, correct or extend it, and record sessions." Mei marks all three items as stated by the listing at claude.com/marketplace/plugins/aws-context.